**Q: Am I right that the Claude Security plugin for Claude Code doesn't need a background service running? I'd like to avoid managing another process.**

A: That's correct. The plugin runs entirely inside your Claude Code session, with no separate process and no daemon. It is the in-session version of Claude Security, which is Anthropic's hosted product for vulnerability detection and patching (claude.com/product/claude-security). The name therefore covers two things: the hosted product, and the Claude Code plugin whose scans and fixes take place in the session you already have open.